**A type checker rejects `betas=` on a Python model lookup**

Static checking catches this migration problem before the code runs. With the Claude Python SDK for API version `2026-10-21`, the first call below is flagged, and running it produces a `TypeError`:

```python
# Before
page = client.models.list(betas=[beta])

# After
page = client.beta.models.list(betas=[beta])
```

`client.models.retrieve()` refuses the argument in the same way, and the key is missing from `anthropic.types.ModelListParams` as well. The fix is to insert `.beta` and call the method on `client.beta.models`.